**Recipe: a batch of grant applications with double-checking and a gap report**

*Goal:* screen a large batch of applications, have every screening checked, and learn which applications were never read.

*Feature:* dynamic workflows in Claude Managed Agents (beta, header `managed-agents-2026-04-01`). The agent writes a workflow, a program that runs many agents in phases, and the server executes it in the background as a workflow run. This needs the `multiagent_20261001` type, which isn't available on Amazon Bedrock.

**Step 1. Put the method in the system prompt** (Python SDK):

```python
agent = client.beta.agents.create(
    name="Grant Screener",
    model="claude-opus-5-6",
    system=(
        "You screen grant applications. Start a workflow run for more than a few; handle one or two yourself. "
        "In a run, use one agent per application. A second agent then reviews every application, "
        "flagged or not, for what the first missed. Redo and re-review anything that fails review. "
        "One agent failing must not fail the run. List any application an agent couldn't read as not covered, "
        "and tell me which ones when the run ends. Give the run a one-hour time limit."
    ),
    multiagent={"type": "multiagent_20261001", "workflows": {"type": "enabled"}},
)
```

Three aspects of the run are shaped in plain language here. The split assigns one agent per application. The check sends a second agent over all of them, not only those with findings, and repeats until redone work has been reviewed again. The failure rule turns an unreadable application into a "not covered" entry in the final report. The time limit takes a single sentence.

**Step 2. Create a session** with this agent in the ordinary way.

**Step 3. Send a `user.message`** that describes the job. It may ask for a run directly:

```text
Screen this round's applications against the eligibility criteria. Use a workflow run.
```

No additional API call starts the run. The agent reads the message and determines whether and when to begin one.